**Do I need different syntax to add an MCP server from PowerShell? And can I check on it once I'm chatting with Claude?**

No special syntax is needed. Claude Code's `claude mcp add` command, which registers a Model Context Protocol (MCP) server, works the same in every shell, PowerShell and Command Prompt included. Run it in your terminal, outside a `claude` session:

```bash
claude mcp add --transport http claude-code-docs https://code.claude.com/docs/mcp
```

Once you are inside a `claude` session, the command to use is `/mcp`:

```text
/mcp
```

It lets you check and manage the servers that you have already added. So the terminal command handles registration, and `/mcp` covers status and management during a session.